Tree-Structured Planning is the name of a plugin listed in the Claude marketplace on claude.com. Its maker goes by the same name, Tree-Structured Planning. The listing describes the plugin as a "Tree-Structured Planning integration for coding agents," meaning that it connects Tree-Structured Planning, abbreviated TSP, with agents that write code. For more information, the listing points readers to https://treestructuredplanning.com, and it also includes a link for viewing the plugin's source.